`invalid_request_error` (400), `authentication_error` (401) and `permission_error` (403) from the Compliance API's Security posture endpoint use the error body shared across the Compliance API. A 400 means a missing or invalid `anthropic-version`, a query parameter, or the Compliance API not enabled for the parent organization; fix what `error.message` names. A 401 means the key is missing, not recognized, or not a Compliance Access Key or Admin API key; send a valid Compliance Access Key in `x-api-key`. A 403 usually calls for a key with `read:compliance_org_data` or `read:org_audit`.